Over a weekend, an essay-feedback service for high schools plans to move its heavy grading load from Claude Opus 5 to Claude Opus 5.6. A trial cutover returned 429 errors within minutes, even though token counts stayed under the per-minute rate limits.

A sharp increase in usage can itself trigger 429 errors on the Claude API. The cause is a ramp limit, which caps how fast an organization's token usage on a model can grow. Each model has its own ramp limit, so high volume on Claude Opus 5 doesn't carry over to Claude Opus 5.6. On the Messages API, `error.details.error_code` is `ramp_limit_exceeded` in this case.

The fix is to shift heavy traffic between models gradually: send a small share of essays to Claude Opus 5.6, hold at a level where requests succeed, and then raise the share step by step.